**The Skill already passed security review in its first release. For a small update, can we skip review and run a couple of spot checks?**

No. For Agent Skills running in production on Claude Platform, treat every update as a new deployment that requires a full security review. The earlier approval does not carry over to the new version.

Run the full evaluation suite too, and require it to pass before promoting the version. That suite is the set of representative queries covering cases where the Skill should trigger, cases where it should not, and ambiguous edge cases. The security review includes reading all content in the Skill directory, running scripts in a sandbox, and checking for adversarial instructions, network calls, and hardcoded credentials.